A chat assistant built on the Claude API may sit idle for a while, and then a person types a message and watches the screen for the reply. That first request after the lull is user-visible, which is the single condition under which pre-warming the prompt cache makes sense for latency. An unattended pipeline with the same idle gaps does not meet the condition. Since the API bills for pre-warming, using it where no one sees the first wait adds cost with no visible gain.